**Q: I'm new to Docker on AWS. What exactly do I type to get the riv2025-long-horizon-coding-agent-demo agent image uploaded?**

The image for Anthropic's archived riv2025-long-horizon-coding-agent-demo goes to ECR, the AWS container registry. Start with `make show-config` and look for `ECR_URI` in the output. Then log in, build and push, replacing `<ECR_URI>` with that value:

```bash
make show-config   # look for ECR_URI

aws ecr get-login-password --region us-east-1 --profile default | \
  docker login --username AWS --password-stdin <ECR_URI>
docker build --platform linux/arm64 -t <ECR_URI>:latest .
docker push <ECR_URI>:latest
```

Keep the `--platform linux/arm64` flag. The repository's CLAUDE.md notes that images must be ARM64 because AWS Bedrock AgentCore, where the agent runs, uses Graviton. The repository was built for AWS re:Invent 2025 and is no longer maintained.